An engineer who says "I want as much control as Claude's build paths allow" is also agreeing to do more of the implementation. The agent loop will be theirs to write, and the tools and infrastructure will be theirs to operate. Of the three paths for building with Claude, the one that matches this request is the Messages API. The Claude Agent SDK and Claude Managed Agents each offload more of the work to Anthropic.